Harness-side skill injection is a technique recommended in Anthropic's "A guide to the anatomy of effective commerce agents." It applies when a skill is predictable from a signal the team already has, such as the page the user arrived from. In that case the harness injects the skill before the first model call, which skips the extra model turn that loading the skill would otherwise cost.